A QA engineer needs to fake Claude's replies so that her team's test suite can run offline. Her first mock returned just a text string, and the parsing code broke on it straight away.

She can model the mock on a successful (200) response from the Claude Messages API (`POST /v1/messages`). In the beta API reference's example, the response has `"type": "message"`, `"role": "assistant"` and an `id` starting with `msg_`. An abridged version looks like this:

```json
{
  "id": "msg_013Zva2CMHLNnXjNJJKqJ2EF",
  "content": [{"citations": null, "text": "Hi! My name is Claude.", "type": "text"}],
  "diagnostics": null,
  "model": "claude-opus-5-5",
  "role": "assistant",
  "stop_details": null,
  "stop_reason": "end_turn",
  "stop_sequence": null,
  "type": "message",
  "input_transformations": []
}
```

The reply text lives in a block inside the `content` array. The full example also carries the top-level fields `usage`, `container`, `context_management` and `incomplete_content`, so a complete mock includes those as well.